**We're setting up a few OpenTelemetry destinations for our Claude API organization, and the URLs all look alike. Can I give each one a label?**

Yes, use `display_name`. It is an optional body parameter on `POST /v1/organizations/telemetry_destinations` that holds a human-readable name for the telemetry destination. The name is a string of 1 to 255 characters, so an empty string is too short. The parameter also accepts `null`, and you can leave it out, since only `endpoint_url` and `workspaces` are required to create a destination. A request body with a name looks like this:

```json
{
  "endpoint_url": "https://gateway.example.com",
  "workspaces": { "type": "all" },
  "display_name": "Main collector"
}
```